# Worked example: from a changed `RoleDigest` to a saved workspace

Tomás is connecting an Amazon S3 bucket as customer-owned storage for Enterprise Frontier Safeguards (EFS), a beta offering that can keep a workspace's Sealed Safety Data in a bucket in his company's AWS account. While copying the CloudFormation command from the Claude Console's **Connect storage** dialog, he changed the `RoleDigest` value. **Test setup** now reports that Anthropic could not assume the verify role. His IAM roles don't have fixed names such as `anthropic-efs-ingest`.

He opens the stack whose deploy succeeded and checks **Created time** under **Stack info** and `BucketName` under **Outputs**. The time matches his first deploy for this bucket, so he deletes the stack. That leaves the bucket and KMS key in place. He deletes the unused bucket and a failed stack named as in the dialog's command, then runs the command unedited with the dialog's file.

The dialog is closed by now, so **Test again** isn't available. He clicks **Finish setup** in **Storage destinations**, then **Test setup**, and it passes. A continued failure would have gone to his Anthropic account team.

Days later he selects the bucket for a workspace for the first time, and the save triggers the same checks again. The Console lists a failed one in a dialog. A refusal here can follow a change to a bucket setting, the KMS key, an IAM role or an AWS organization policy, or another Anthropic organization's use of part of the setup. A colleague had edited a role, and Tomás fixes it.

His next save says only that workspace settings failed to update. He confirms that the bucket is still chosen under **Sealed Safety Data storage** and **Safety Case and Transcript storage**, then saves again successfully. Had the error recurred, he would have contacted the account team.